**One options dictionary reused for two different tools**

To save typing, the developer of a used-car valuation service wrote a helper that copies the same options onto the agent's search tool and its page-reading tool. The two tools do not take the same options.

In Claude Managed Agents (beta header `managed-agents-2026-04-01`), the web tool entries of the agent toolset accept `enabled`, `permission_policy` and four more settings:

| Setting | `web_search` | `web_fetch` |
| --- | --- | --- |
| `allowed_domains` | yes | yes |
| `blocked_domains` | yes | yes |
| `user_location` | yes | no |
| `max_content_tokens` | no | yes |

The helper can share a domain list, as long as each entry has only one list type. Localization goes on search, and the page content cap goes on fetch. In Python:

```python
sites = ["example.com"]
configs = [
    {"name": "web_search", "allowed_domains": sites,
     "user_location": {"type": "approximate", "country": "US",
                       "timezone": "America/Los_Angeles"}},
    {"name": "web_fetch", "allowed_domains": sites,
     "max_content_tokens": 50_000},
]
```